**One changed line on a familiar invoice**

A drone-survey company has pledged a level of spending with AWS, and its field-report writer uses Claude on Amazon Bedrock under an IAM role. The developer proposing a move to Claude Platform on AWS is asked for a two-column list of what survives and what shifts.

Three items go under "survives." AWS IAM with SigV4 request signing is still an authentication method. AWS commitment retirement continues. AWS remains the party that issues the invoice. Under "shifts" goes the billing channel, which changes from a native AWS service to AWS Marketplace. Signing details change too: the SigV4 service name becomes `aws-external-anthropic`. Negotiated discounts and AWS Marketplace private offers don't transfer automatically between the two platforms, so any special pricing has to be arranged with the Anthropic account representative.